**Q: I assumed a background summarizer must hold its lock for the entire Claude API call to be thread-safe. Is that how the Cookbook's instant compaction does it?**

No. In the Claude Cookbook's Python class `InstantCompactingChatSession`, `_background_memory_update` takes its `threading.Lock` only to read shared state and to write results. The API calls that create or update the summary (the session memory) run between the two locked blocks:

```python
try:
    with self._lock:
        current_session_memory = self.session_memory
        last_index = self.last_summarized_index
    if current_session_memory is None:
        new_memory = self._create_session_memory(messages_snapshot)
    else:
        new_messages = messages_snapshot[last_index:]
        if not new_messages:
            return
        new_memory = self._update_session_memory(new_messages)
    with self._lock:
        self.session_memory = new_memory
        self.last_summarized_index = snapshot_index
        self.tokens_at_last_update = current_tokens
        self.last_update_time = time.time()
except Exception as e:
    print(f" [Background] Error updating memory: {e}")
```

With no new messages since the last summary, the method returns early. Exceptions are caught and printed.